**Q: I'm writing a mock server to test Go code that edits memories in a Bedrock memory store. I registered PATCH and PUT handlers for updates, and neither one gets hit. What does the Anthropic SDK send?**

It sends POST. In the Anthropic Go SDK (anthropic-sdk-go), the beta method `client.Beta.Bedrock.MemoryStores.Memories.Update` calls `POST /v1/memory_stores/{memory_store_id}/memories/{memory_id}`, so register a POST handler on that path.

```go
// params is an anthropic.BetaBedrockMemoryStoreMemoryUpdateParams
memory, err := client.Beta.Bedrock.MemoryStores.Memories.Update(ctx, memoryID, params)
```

The method takes a context, the `memoryID` string and an `anthropic.BetaBedrockMemoryStoreMemoryUpdateParams` value, and it returns `(*anthropic.BetaManagedAgentsMemory, error)`. Creating a memory with `Memories.New` is also a POST, so your mock has to tell the two apart by path: creation ends at `/memories`, and an update adds `/{memory_id}`.